A `null` value marks the last page when a client lists local or remote sessions through Anthropic's Compliance API. The field to watch there is `next_page`, the token otherwise passed back in the `page` parameter. Elsewhere in the API, under the cursor scheme and the page-token scheme alike, paginated responses include a boolean for this purpose. The session endpoints do not send that boolean, whose name is `has_more`.